# Decision Guide: Speeding Up a Plugin Command That Calls MCP Tools

A Claude Code plugin command that depends on MCP (Model Context Protocol) tools can be checked against four questions. The answers follow the tool-usage guide in the mcp-integration skill of Anthropic's plugin-dev toolkit.

**Does the command fetch many items one ID at a time?** Replace those individual queries, which the guide says to avoid, with a single search call. Pass filters such as `project_id`, `status` and `limit` to a tool like `mcp__plugin_api_server__search`, and process everything that comes back.

**Is the result of an expensive operation needed more than once?** Cache it. After calling a costly tool such as `mcp__plugin_api_server__analyze`, store the results in a variable and use the stored copy for later operations. Fetch again only if the data changes.

**Are several calls independent of one another?** Run them in parallel, which the guide says Claude handles automatically. The condition is that no tool depends on another. The command waits until all of the calls complete and then combines what they returned:

```markdown
Steps:
1. Make parallel calls (Claude handles this automatically):
   - mcp__plugin_api_server__get_project
   - mcp__plugin_api_server__get_users
   - mcp__plugin_api_server__get_tags
2. Wait for all to complete
3. Combine results
```

**Will the work still take a long time?** Warn the user at the start, for example with "This may take a minute...". Divide the job into smaller steps, show incremental progress as they finish, and close with a final summary. Ordinary calls get feedback too: the guide has the command say what it is about to do before the MCP call and show progress after it.